**Where did the gateway token go after sign-in?**

A desktop support technician has looked after Claude Code on developer laptops for a year. The finance team now uses Claude for Excel through the company's LLM gateway, the service that routes requests to the chosen model provider. Handling a sign-in ticket, she opens the operating system's keychain and then the environment variables, expecting to find the gateway token there.

Those are the places where Claude Code stores its credentials. The Claude Office add-ins for Excel, PowerPoint, Word and Outlook work differently: they keep gateway credentials in browser localStorage, inside a sandboxed iframe. Her checklist therefore needs two entries. For Claude Code, credential storage means the OS keychain or environment variables. For the Office add-ins, it means the browser localStorage of the sandboxed iframe.